`k12-lesson-plan-creation`, Anthropic's skill for building standards-aligned lesson plans, has a specific rule for parallel variants, meaning items such as per-group supports, per-phase differentiation and tiered look-fors. Its output contract places these variants side by side so that they can be compared, at about 25 words or fewer each. Writing them as back-to-back multi-sentence paragraphs is never allowed. The rule is one of the contract's brevity requirements for every document.